**Self-hosted Managed Agents pages show me an access notice. Who unlocks it?**

*I belong to two Claude Console organizations, and I'm fairly sure one of them was set up for self-hosted Claude Managed Agents.*

Try that organization first. Sign in to the Claude Console at https://platform.claude.com, switch to the organization that already has access, and reload the page you were viewing. If it turns out that neither of your organizations has it, access has to be requested: contact your Anthropic account team and ask for self-hosted Claude Managed Agents. Those are the two routes, membership in a Console organization with access or a request through the account team.